Kofi administers a development server that several engineers use with Docker and that is snapshotted each night. One engineer made an MCP testing container remember its state across runs, and Kofi asks what now lands on disk and who can read it.

With a volume mounted on `/home/node/.mcp-inspector` and no key supplied, the MCP Inspector container writes secrets in plaintext to `secrets.json` on that volume. The file receives every OAuth token acquired, plus every client secret and every stdio `env:` value (an environment value for a locally spawned server) that the user saves.

Root can read it, and so can every member of the host's `docker` group and anyone who obtains a backup, snapshot or copy of the volume. Kofi's nightly snapshots count. The remedy is an encryption key passed with `MCP_INSPECTOR_SECRET_KEY_FILE`, though even encrypted secrets on disk carry moderate risk.